**Questions from a plugin author shipping Claude Code subagents**

*What will my subagent be called in the @-mention list?*
When your plugin is enabled, its subagents appear in the Claude Code typeahead under a scoped name, made of the plugin name, a colon and the agent name. An example is `my-plugin:code-reviewer`. Organizing agents into subfolders adds a segment, as in `my-plugin:review:security`.

*Must users type the scoped name to run a session as my agent?*
No. `claude --agent security-reviewer` works with the agent name alone. If another plugin also provides an agent with that name, users disambiguate with `claude --agent my-plugin:security-reviewer`. For an agent in a subfolder of the plugin's `agents/` directory, the scoped form includes the subfolder: `claude --agent my-plugin:review:security`.

*How does a `SubagentStart` or `SubagentStop` hook target my agent?*
These hooks, which react to a subagent beginning or completing, use a matcher to select an agent type. Plugin subagents are matched by the plugin-scoped identifier, such as `my-plugin:db-agent`, while project-level and user-level subagents are matched by their frontmatter `name`. A scoped name has a colon in it, so it is treated as an unanchored regular expression. Writing `^my-plugin:db-agent$` limits the match to that one agent.

*Can I check how dependably Claude delegates to my agent?*
Yes, with `claude plugin eval`, which applies to subagents that ship in a plugin. Instead of you trying realistic prompts one by one, it runs every prompt both with and without the plugin and scores the results.